**How `k12-lesson-differentiation` chooses a primary scaffold**

The social studies reference of Anthropic's `k12-lesson-differentiation` skill instructs Claude to pick the primary scaffold, the main support for a task, according to the disciplinary thinking type involved, such as chronological reasoning or primary source analysis. Grade level is not the basis for the choice. If the thinking type spans categories, the instruction is to pick the scaffold for whichever part is the harder lift for below-level students.